**Briefing: subpoenas, insurance notices and the limits of a template**

*Subject:* the `/legal-response` skill in Anthropic's Legal Productivity Plugin (knowledge-work-plugins repository on GitHub), which generates replies to legal inquiries from configured templates.

*The main warning.* The skill attaches a critical note to its subpoena / legal process category: "Subpoena responses almost always require individualized counsel review. Templates serve as starting frameworks, not final responses."

*What the subpoena category covers.* It holds four types of document: an acknowledgment of receipt, an objection letter, a request for extension and a compliance cover letter. A template here should carry the case reference and the jurisdiction, along with specific objections if there are any. It should also confirm preservation, give a timeline for compliance and, where applicable, refer to the privilege log.

*What the insurance category covers.* Insurance notifications take three forms: the initial claim notification, supplemental information and a response to a reservation of rights. Templates for them should state the policy number and coverage period, describe the matter or incident, lay out a timeline of events and include the coverage confirmation being requested.

*How templates mark their own limits.* An escalation trigger is a condition under which a templated reply should not be used. The skill's Template Creation Guide has the author of a new template name the situations in which it should not be used and the characteristics that signal a matter needs individualized attention. The guide insists that these triggers be specific, on the ground that vague triggers are not useful.

*General caution.* The skill assists with legal workflows and does not give legal advice. Qualified legal professionals should review generated responses before sending, especially for regulated communications.